**Limits on a plugin header command**

Ten seconds, exit code 0, and a single JSON object on stdout that maps header names to strings: that is what Claude Code expects from a command that generates headers for a plugin archive download. A bearer-token script, for example, would print:

```json
{"Authorization": "Bearer eyJhbGciOiJSUzI1NiJ9"}
```

The command string has limits too. Only printable ASCII is allowed, 500 characters is the maximum, and four or more consecutive spaces are not permitted. These rules govern `headersHelper` (Claude Code v2.1.238 or later) whether it is on a plugin entry or a marketplace `url` source.